An expired token and a revoked token get different handling in a Zoom integration's backend: expiry can be met with a refresh or with re-authentication, while revocation leads to re-authentication. Both cases are sorted out before scopes or resource permissions are examined. They make up the first step, named Check Token Validity, of the authorization validation flow that the partner-built Zoom plugin for Claude describes in its Authorization Patterns reference.